**Esc, `closeOnEscape`, and Ctrl+X then X in a Claude Code mod**

Esc moves keyboard focus from a Claude Code mod's pane or band (the areas a mod plugin draws in) back to the prompt. With `closeOnEscape: true`, the same key also closes the pane. Ctrl+X then X is the direct way to close a focused pane, and it works even while one of the pane's text fields has the focus.